# Design note: where `OTEL_LOG_MANAGED_SETTINGS` may be set in Claude Code

Administrators read the OpenTelemetry event `claude_code.managed_settings_resolved` (Claude Code v2.1.274 or later) to spot machines running on an unexpected managed source, to find failing policy helpers, and to learn why a machine refused to start. The default payload names the managed sources and gives the policy helper's state. The settings are not part of it.

One variable extends the payload. Setting `OTEL_LOG_MANAGED_SETTINGS` to `1` attaches `managed_settings.settings`, which is redacted, and `managed_settings.resolved_sha256`, which is a digest. In a settings file it goes in the `env` block:

```json
{
  "env": {
    "OTEL_LOG_MANAGED_SETTINGS": "1"
  }
}
```

Whether the variable takes effect depends on where it is placed.

| Location | Turns it on? |
|---|---|
| `env` block of managed settings | Yes |
| `env` block of user settings | Yes |
| `env` block passed with `--settings` | Yes |
| Environment that Claude Code is launched with | Yes |
| Project settings | No |
| Local settings | No |

**Why project and local settings are ignored.** A cloned repository can write both, so Claude Code doesn't let a value there enable the extra attributes. An engineer who commits the block above to a repository's project settings will still see events without the two attributes.

**Why server-managed settings need no prompt.** Claude Code has a security approval dialog for server-managed settings, and this variable can be set there without showing it. The added data is the organization's own policy in redacted form, and it rides on an event that the same organization is already receiving.